**The `phone:read:voicemail` scope**

`phone:read:voicemail` is a Zoom Phone granular OAuth scope that also comes in the forms `phone:read:voicemail:admin` and `phone:read:voicemail:master`. The granular scopes reference of the Zoom plugin, a partner-built Claude plugin in Anthropic's knowledge-work-plugins repository, lists it against three API endpoints: "Get voicemail details", "Get user voicemail details from a call log" and "Download a phone voicemail". Each of the three appears with the unsuffixed scope and with both suffixed variants.